**Rewinding old sessions in Claude Code never gave me an error before. Now I'm seeing "No files were restored." Did an update break `/rewind`?**

You may be seeing a failure that older versions hid. Before Claude Code v2.1.260, a `/rewind` code restore silently skipped any file whose backup was missing, and the rewind appeared to succeed even though that file wasn't restored.

Claude Code now reports `No files were restored` when a restore fails on at least one file and restores none. Old sessions are prone to it because the retention sweep deletes backups, by default about 30 days after the session last saved one. When the backups are gone, ask Claude to reverse its edits or use version control.